Oleksandr logs every approval request that his research assistant agent sends while it drafts a plan. The log shows no web searches, although the plan clearly draws on them.

His agent runs in the Claude Agent SDK's `plan` permission mode, and his log sits in the `canUseTool` callback. When auto mode is available and no allow rule approves a call, Claude Code can send the call to auto mode's classifier, a model that allows or blocks each action it reviews, and the callback isn't involved. Calls such as these can take that route:

* Shell commands
* Web fetches
* Web searches
* Calls to MCP tools that their server marks read-only

This review is on by default, and setting `useAutoModeDuringPlan` to `false` turns it off. While it is off, web searches and read-only MCP tool calls reach the callback when no allow rule approves them.